A continuous-integration startup has an agent configured with a custom tool called `run_tests`, and a local function that does the testing. The developer wants to describe that function once, with its input shape, so the SDK can call it.

For the Claude Managed Agents session tool runner in TypeScript, which executes allowed custom tool calls, tools are defined with `betaZodTool`. It takes a `name`, a `description`, a Zod `inputSchema` and an async `run` function:

```typescript
import { betaZodTool } from "@anthropic-ai/sdk/helpers/beta/zod";
import { z } from "zod/v4";

const runTests = betaZodTool({
  name: "run_tests",
  description: "Run the test suite",
  inputSchema: z.object({ test_path: z.string() }),
  run: async () => "All 42 tests passed.",
});
```

The `name` must match the custom tool's name on the agent, and `z` is imported from `zod/v4`. The tool then goes into the `tools` array of `client.beta.sessions.events.toolRunner`.